To have Claude turn quarterly results into a slide deck, a Python program supplies two things: a prompt that describes the slides and a skills list that names the file-building capability to use. In the Claude Cookbook notebook on Skills for financial applications, published October 15, 2025, that list holds one dictionary whose `type` is `"anthropic"`, whose `version` is `"latest"`, and whose `skill_id` is `"pptx"`, the identifier of Anthropic's PowerPoint skill. Both the executive summary and the investment committee deck are produced this way.

```python
skills = [{"type": "anthropic", "skill_id": "pptx", "version": "latest"}]
```